Sometimes you don't yet know an end customer's country when creating its Claude API user profile. The right move is to leave the field out instead of filling it with a stand-in, and the same goes for any other unknown detail. Once a value has been set, you can swap it for another but you can't empty it again. This replace-only behavior applies to the values in `external_user_details`.